A three-way match checks three documents against each other: the vendor's bill, the purchase order and the receiving ticket. In Anthropic's Small Business plugin the match runs once the bill comes in, and purchase orders are read for it at that point. The skill that performs it puts no purchase orders into the ledger itself. The plugin's `restock` skill identifies that skill as `ap-processor`.